"Nevermind, cancel that," says a driver to an in-car voice assistant after dictating three errands. The app forwards the phrase as ordinary text, so it lands fourth in line, behind the errands it was meant to stop.

Claude Managed Agents processes user messages in order, which is why a typed or spoken cancel arrives too late. The right event is `user.interrupt`. It jumps the queue ahead of any pending user messages and forces the session into `idle`, making it the fit for "stop", "nevermind" and "cancel" commands. The app detects the phrase and posts an event of type `user.interrupt` to `POST /v1/sessions/{id}/events`.

There is one exception. When the session is paused at its budget (`stop_reason: budget_reached`, the pause that prevents overspending), the interrupt is accepted and ignored. It is never persisted and changes nothing.